**Q: How are the eight predictions in Anthropic's 2026 Agentic Coding Trends Report organized?**

They fall into three categories: foundation, capability and impact. Foundation trends are the ones Anthropic believes will reshape how development work happens. Capability trends look to expand what agents can accomplish. Impact trends are those Anthropic anticipates will affect business outcomes and organizational structures.

Each category in the 2026 Agentic Coding Trends Report addresses a different subject: the way development work gets done, the range of what coding agents can do, and the effects on businesses and how organizations are structured. All three contain Anthropic's predictions about what will define agentic coding in 2026, and together they cover the report's eight trends.